The owner of an online pottery supply shop, Tomasz, has a Semrush report flagging links from other sites to his own. Some look odd, and he cannot tell which are merely questionable and which are serious enough to hand to a specialist.

That sorting is the job of `semrush-backlink-audit`, a skill in the Semrush Skills - Automations.app plugin listed in the Claude marketplace. Backlinks are links from other sites pointing to a site, and Backlink Audit is the Semrush tool whose findings the skill reviews.

According to its listing, the skill distinguishes suspicious signals from evidence requiring expert escalation. The two categories are kept separate, which matches Tomasz's question. He adds the plugin through "Add to Claude" on its marketplace page and uses this skill to review his Backlink Audit findings.